The workspace trust dialog is the prompt that Claude Code shows in an interactive session when it is started in a folder the user hasn't trusted. Model Context Protocol (MCP) servers defined in a project's `.mcp.json` have their own approval prompt, which some sessions skip. A session started with `-p` shows neither the trust dialog nor the server approval prompt.